An engineering director is hiring a data analyst who might work from either of two company sites, and the choice hasn't been made. He assumed he could leave it out of the paperwork until later, and he is surprised to be asked about it while drafting the offer.

The question comes from the `/draft-offer` skill in Anthropic's HR plugin, part of the `knowledge-work-plugins` repository, which drafts offer letters for new hires. Among its inputs is location, phrased as "Where will they be based?", with the reason given beside it: location "affects comp and benefits". Pay and benefits both depend on the answer, and both appear in the draft, in the compensation table and the benefits summary. If the director hasn't decided yet, the skill tells Claude to help him think through missing details.